**Q: Our test setup of the self-hosted Agent Proxy for Claude Code works on a Linux VM, and the runners use it. What else should be on my list before calling it production?**

Four areas come with a production deployment of the self-hosted Agent Proxy, which is in public beta. The first is runner registration: a runner registers either through the proxy or directly. The second is paths around the proxy. The third is the limits on git and GitHub, and the fourth is Kubernetes, where the proxy can run in a pod.

These four concern the proxy. The runner fleet of a Claude Code self-hosted environment has a separate production list, made up of hardening, egress, and git.